One component, a hook named `register.tsx`, makes up the whole of the listed contents of a GLP Labs plugin about Claude's usage limits. Its Claude marketplace page names that file, labelled Hook, in the part that shows what a plugin includes, and nothing else appears beside it. The plugin in question is Ampolletta, categorized under Claude settings.